The commerce-architecture skill, part of the commerce-builder plugin in anthropics/commerce-agents, covers two patterns of the reference agent. First, one model handles each conversation and procedures are skills, replacing a router or one agent per domain; the relevant code includes `stream_turn` in the role's `orchestrator.py` and `SkillRegistry` in `commerce_common/skills.py`, where the role is shopping or merchant. Second, each rule sits at the layer matching how often it applies. That replaces designs that put a rule needed on most turns inside a skill, or place a single tool's rule in the prompt.